**I was scanning the connector list for Anthropic's sales plugin and I think Apollo shows up in two places. Did I read that correctly?**

You did. In the sales plugin from Anthropic's knowledge-work-plugins repository, Apollo is an included server under two categories: sales engagement and data enrichment. For sales engagement, which has the shared placeholder name `~~sales engagement`, the plugin includes two servers, Outreach and Apollo, and names Salesloft as another option. Under data enrichment (`~~data enrichment`), Apollo appears next to Clay, ZoomInfo, Lusha and Crunchbase.